Every request Noor sends in Claude Code ends with a pasted reminder that her game studio's build targets a handheld console. The repeated sentence clutters her conversation, and she sometimes forgets it.

A Claude Code mod can supply it for her. A hook on `prompt.submit`, the event for a submitted prompt, adds text that only Claude reads by returning `next({ ...e, context: [...(e.context ?? []), extraText] })`. Here `e` is the event and `next` passes it to the next handler. Her JavaScript hook:

```javascript
on('prompt.submit', async ($, e, next) => {
  const extraText = 'The build targets a handheld console.'
  return next({ ...e, context: [...(e.context ?? []), extraText] })
})
```

Spreading `e.context ?? []` keeps any context an earlier hook added. Noor's message looks the same in the transcript, while Claude also reads the extra line.